A Windows user whose old Claude Desktop sessions sit on a network share or a mapped network drive must copy that folder onto a local disk before importing, because Claude Desktop on third-party (3P) can't import it from those locations. Once the folder is on the computer, whether it is a backup or came from a different machine, it can be added as an extra location in step 2, **Claude & Code**, of the **Import from Claude** wizard.